**Suppose Anthropic can't use our Default Workspace's key for an afternoon. Is anything at risk on the webhook side?**

Yes, events are. Organization webhooks (beta) remain available on the Claude API when you use customer-managed encryption keys (CMEK), but they have a failure mode. For as long as Anthropic can't use your Default Workspace's key, organization webhook endpoints that depend on that key lose their events.

The dependency comes from what the key protects: when the Default Workspace uses a key, the names, descriptions, and signing secrets of organization webhook endpoints are encrypted with it. If your systems act on those events, account for the loss when you plan anything that makes the key unusable.